In a floor-plan tool for interior designers, a Python dispatcher takes each agent session from the queue, starts a detached container for it and moves on to the next one. The developer asks which side should declare the work stopped: the dispatcher, or the container that does the job.

For self-hosted sandboxes in Claude Managed Agents (beta), a separately launched sandbox owns the stop call. The Python SDK's poller is told so through `auto_stop=False`:

```python
async for work in client.beta.environments.work.poller(
    environment_id=environment_id,
    environment_key=environment_key,
    auto_stop=False,  # the launched sandbox owns the stop call
):
    await launch_container(work)
```

Here `client` is an `AsyncAnthropic` instance, and `launch_container` is the dispatcher's own function for starting the container. The setting belongs in any Python poller loop that hands each claimed work item to a sandbox of its own.